Two Claude Managed Agents (beta) sessions started with the same `environment_id` do not see each other's files, because every session runs in a separate sandbox instance, which for cloud environments is a fresh Linux container. What the sessions have in common is the configuration. That configuration is the environment, and it stays in place until the developer archives or deletes it.